**What happens to a scheduled deployment when its model is retired?**

*I've got a scheduled deployment on Claude Managed Agents, and the model behind it has a retirement date coming up. If I miss the date, does it just fail one run and keep going on schedule?*

It doesn't keep going. In Claude Managed Agents (beta), after the model is retired, the next scheduled run fails and the deployment stops starting sessions.

The fix is to move the deployment to the new agent version. Update the agent to a supported model, which creates that version, and then move the deployment onto it. Updating the agent alone isn't enough, because scheduled deployments remain on the old version until you move them. Do both steps before the retirement date listed on the Model deprecations page.